**Copied from the wrong ticket**

A developer at a bicycle-rental startup has two requests open side by side and pastes a value from the wrong one while installing the software that lets Claude Enterprise reach the fleet-status MCP server. Setup saves it. Her first idea is to have an Owner create a brand-new MCP tunnel and start over.

Claude Enterprise MCP tunnels have a narrower fix. When setup has stored the wrong domain or the wrong ID, you correct the value that setup stored. Anthropic documents the procedure under the title "Wrong domain or ID."

Starting over has a cost. An organization can have 10 tunnels that aren't archived, and research preview tunnels in claude.ai count toward that number. Each connect token and setup token also works for one tunnel only, so a replacement tunnel would need its own tokens from an Owner.